**Features that customers trigger without typing a request**

A wholesale platform for cafés uses Claude in three places, and buyers never phrase a request in any of them. The developer wants to know where such background features fall.

Claude Platform classifies offerings as promptable or non-promptable by what end customers can do. Three of its typical non-promptable offerings start from an action:

- **Product descriptions:** browsing the catalog shows descriptions written from the developer's product data (fixed output).
- **Expense categorization:** submitting a transaction returns a category from the developer's list (fixed output).
- **Fraud check:** making a purchase gets "Approved" or "declined" (limited instructions and output).

A café owner who scrolls through coffee beans, logs a milk delivery, and pays for an order meets all three. The wholesale features are non-promptable if they work like these typical versions.